**Code review: a Python tool that passes email text to Claude**

*Context: an agent on the Claude API that uses async tools, whose results can arrive well after their calls. The submitted function builds the content of a tool result from an inbound email.*

```python
def email_result(body: str) -> str:
    return body
```

**Finding 1: the body is attacker-influenced.** An email comes from outside your control, like a ticket, a build log or a fetched page. Its author can embed instructions meant to redirect Claude, which is called indirect prompt injection and is possible with any tool. Handle this output as untrusted, along with first results, late results of async calls, and whatever other tools return while a call is running.

**Finding 2: no origin label.** The result should tell Claude where the text came from, and your code should be what adds that statement.

**Finding 3: raw angle brackets.** Replace `<` with `&lt;` and `>` with `&gt;` before third-party text goes into a result.

A revision that covers the second and third findings:

```python
def email_result(body: str) -> str:
    escaped = body.replace("<", "&lt;").replace(">", "&gt;")
    return f"Body of an email from an outside sender:\n{escaped}"
```

Don't reuse the escaping for text that Claude must see exactly, such as source code that it edits.

**Finding 4: placement.** Send the returned string inside a `tool_result` block. Tool output doesn't belong in the `system` prompt or in a plain user `text` block.

**Residual risk.** These changes reduce the danger without eliminating it. Injected text can't pass checks that your own code enforces, yet it can still influence which approved step or listed value Claude picks, and at what moment.